# Letting Claude stop when a finish condition can never be met

Jonas uses a check in Claude Code that sends Claude back to work until his stated conditions hold. He wonders what happens when a condition simply cannot be satisfied, such as a task depending on something that doesn't exist.

His check is a prompt-based hook (`type: "prompt"`), in which a Claude model reads his prompt and the hook's input and returns a JSON decision. On the `Stop` and `SubagentStop` events, a reply of `"ok": false` passes the `reason` back to Claude, which keeps working. There is one exception. If the reply also includes `"impossible": true`, marking the condition as one that can never be satisfied, Claude Code permits the stop and the turn ends:

```json
{"ok": false, "reason": "what remains to be done", "impossible": true}
```

Jonas can describe this reply in his prompt so the model knows when to use it.